**Questions and answers: very long conversations on the Claude API**

*What is compaction?*
Compaction manages a growing conversation by summarizing its context. Claude Platform shipped it in two forms, one in the client SDKs and one on the server.

*Which form came first?*
Client-side compaction did. Anthropic added it to the Python and TypeScript SDKs on November 24, 2025, where it handles conversation context automatically through summarization when the code uses `tool_runner`.

*Where does the compaction API differ?*
The compaction API performs the summarization server-side, and its purpose is effectively infinite conversations. It launched in beta on February 5, 2026, and the model it was available on at launch was Claude Opus 4.6.

*Could a larger context window hold the history without summarizing it?*
A 1M token context window was the other route. On February 5, 2026 it became available in beta for Claude Opus 4.6, joining Claude Sonnet 4.5 and Claude Sonnet 4. At that point long context pricing applied to requests exceeding 200k input tokens.

*Did Claude Sonnet 4.6 have the large window?*
It did from its launch on February 17, 2026. Claude Sonnet 4.6, a balanced model combining speed and intelligence for everyday tasks, supported extended thinking and a 1M token context window that was then in beta. It also delivered improved agentic search performance while consuming fewer tokens.

*Did the 1M window stay in beta?*
On March 13, 2026 it left beta for Claude Opus 4.6 and Claude Sonnet 4.6, at standard pricing and with no beta header required. It remained in beta for Claude Sonnet 4.5 and Claude Sonnet 4 on that date.